**The Claude's access table in Claude Tag**

The **Claude's access** table appears on the page of each Claude Tag scope: the **Slack** page, a workspace's page, or a channel's page, all opened from the **Channels** tab. It lists every connector, plugin, skill, and repository that reaches that place, including those inherited from a wider scope. A bundle from the **Bundles** tab that reaches the place gets its own row, and the items it brings are listed beneath it. The **Inheritance** column states where each bundle comes from, and does the same for each item outside a bundle.